**How a hosted merchant agent reaches a merchant's systems in commerce-agents**

An agent hosted on Anthropic's Managed Agents platform needs a route to the merchant's back-office systems. In the anthropics/commerce-agents repository, that route is an MCP connection over streamable HTTP to a server that presents the merchant tools and passes the work to a `MerchantBackend`, which in turn talks to the merchant's systems. The default merchant behind it is the retail example's mock one. This component is merchant-mcp-server, kept under `merchant-agent/managed-agents/`, and its script is `merchant_mcp_server.py`.